Randomly shuffling chunks before asking Claude to contextualize them undermines cost savings, so an ingestion job should work through documents in sequence. Every request about a chunk includes the whole parent document, which is stored on one write and reread for the remaining chunks of that file. A document with many chunks yields many rereads per write and benefits more than one with few. The mechanism is Claude's prompt caching, applied to contextual embeddings in the Claude Cookbook contextual retrieval guide published September 13, 2024.